Edit the file, then sync again: that is the whole change process for a Claude Managed Agents (beta) agent defined in version control. The agent's ID is kept in `claude-lock.json`, written by the sync. Changes have to go through the files, because an update made any other way causes the following sync to refuse to run. The CLI command that performs the sync is `ant apply`.